Finding out which API keys still send traffic to a deprecated Claude model takes one CSV download. The file shows usage split by model and by API key, which makes it possible to locate the leftover calls and decide what to update first ahead of retirement. To get it, open Claude Console, go to the Usage page (platform.claude.com/spending/api-usage), and click **Export**.